**Q: Is the folder layout in a customer's Cloud Storage bucket identical to the usual EFS layout?**

It has one more level. In a customer-held Google Cloud Storage bucket for Enterprise Frontier Safeguards (EFS), folders are under `<organization ID>/<user profile ID>/`, whereas other EFS pages show `<organization ID>/`. The longer prefix applies to `review-responses/`, which is where Anthropic reads the customer's responses to Safety Cases, and to `safeguards-data/slab/`. It also applies to the access that the customer grants reviewers. Point this out when you hand over the Terraform file and commands from the Claude Console.